Two connection goals for a remote MCP server in Claude each have their own option. If people should be able to sign up using their Claude account during the connection step, the developer adds Claude as a sign-in option. If an organization's users should auto-connect, meaning that no consent screen appears, the option to use is Enterprise Managed Auth.